A chemist moved into drug delivery because she wants to solve practical problems, yet her abstracts read like fundamental discovery papers and her current project bores her. The Optimization Function Selection skill in Anthropic's bio-research plugin has a principle for each issue. "Align Communication" says a scientist's words should signal their evaluation framework, the standard by which the work is meant to be judged. The skill lists "reveals," "demonstrates" and "shows that" for basic science, "enables" and "provides" among the words for technology, and "solves," "addresses" and "improves" for applications, so her abstracts should use the last group. "Match Project to Values" says a project should fit what the scientist cares about, because "life is too short for misaligned work," which gives her a test for whether to keep the project.